A night-shift nurse has been copying sleep totals from her iPhone into a notebook to see how her rotation affects her rest. Claude for iOS can read that data from Apple Health and chart it. The health features are in beta, require a Pro, Max, or Ultra plan, and are available in the US only.

She asks, "Show me my sleep patterns over the past two weeks." Permission is required, and Claude requests access to specific health data categories when they are needed. The categories are activity, workouts, vital signs, body measurements, sleep, and nutrition. Claude accesses this data only when two conditions are met: her question requires the information, and she has granted permission.

Claude can read Apple Health entries but cannot write or modify them. It is not a medical device and cannot provide medical guidance, so she should always consult a licensed professional.